Judgment calls stay with the finance professional while Claude handles the assembly of the work. That is how Anthropic describes the split when a team drafts a pitch deck or an investment memo, builds a financial model with an audit trail, benchmarks competitors, researches a market, or carries out due diligence. These are the uses Anthropic lists for finance teams working with Claude for Financial Services.